A fleet-management company already shows Claude's answers progressively through the Claude API. Procurement now wants the workload moved to a cloud marketplace, and the lead engineer asks whether live output will survive the move and whether the hand-written HTTP parser can stay.

Messages API streaming is stable on all of these platforms: the Claude API, Amazon Bedrock, Claude Platform on AWS, Claude Models on Google Cloud (in both the Anthropic managed and the Google managed form), and Microsoft Foundry. Progressive output is therefore available wherever among them the company lands.

The parser question has one exception. Streaming is also stable on Amazon Bedrock's `bedrock-runtime` endpoint, but that endpoint does not stream plain server-sent events (SSE). A parser that expects plain SSE lines cannot be assumed to work there unchanged, so the engineer should check which endpoint the migration would use.